**I've got a pretty big repo, and I keep hearing Serena helps Claude with that sort of thing. How does it avoid having Claude read through every single file?**

Serena works at the symbol level, and that is the mechanism its marketplace listing credits. A symbol is a named piece of code such as a class, a function or a method. Serena is an MCP server that gives Claude semantic tools for retrieving code and editing it in terms of those symbols, which, according to the listing, lets Claude navigate a large codebase without reading entire files. The listing summarizes the effect by saying that Serena turns Claude into a coding agent with IDE-like capabilities. For a large repository, the relevant claim is that both finding code and changing it happen symbol by symbol.